**Using plugins on claude.ai or in Cowork**

People who work on claude.ai or in Cowork can install plugins too, but should not assume that the components loading there match the ones Claude Code loads. Components are the pieces a plugin bundles, for example skills, agents, hooks, and MCP servers, and those two surfaces load a different set of them. The packaging itself is shared: it is the same plugin format that Claude Code uses.